The tool runner is an abstraction in the SDK for the Claude API that automates three parts of tool use. It handles the agentic loop, meaning the repeated cycle in which Claude requests tools and the application returns their results. It also takes care of error wrapping and type safety automatically.